**When I spin the mouse wheel quickly in Claude Code's fullscreen view, it speeds up and flies past what I wanted to read. Can I stop that?**

What you're describing is scroll acceleration, controlled by the Boolean setting `wheelScrollAccelerationEnabled`. It defaults to `true`, so Claude Code increases mouse-wheel scroll speed during fast scrolls in fullscreen rendering, the alt-screen terminal renderer. Set it to `false` and each wheel notch scrolls at a constant rate:

```json
{
  "wheelScrollAccelerationEnabled": false
}
```

Any Claude Code settings file can hold the key: your user file at `~/.claude/settings.json`, a project's `.claude/settings.json`, the local `.claude/settings.local.json`, or managed settings deployed by your organization.